# Connector request requesters in the Claude Connectors API

Members of a Claude Enterprise organization can ask for a connector that is listed in the connector directory. The Claude API's List Connector Request Requesters endpoint shows who asked for one such connector:

```
GET /v1/organizations/connector_requests/{directory_connector_id}/requesters
```

It is part of the Connectors API, which is in beta and open to Claude Enterprise organizations only. Claude Platform (Claude Console) organizations cannot use it, and neither can organizations with HIPAA readiness enabled.

## Naming the connector

The path parameter `directory_connector_id` is the ID of the connector's listing in the directory and starts with `mcpd_`. Connector Requests and Connector Request Blocks carry the same value as `directory_connector.id`.

## What counts as an entry

The unit of the list is the request, not the person. Entries are ordered newest first, and a member who was given a decision and later asked again appears once for each request. Only requests from current members are listed. If no current member has asked for the connector, the endpoint responds with `404`.

## Fields of an entry

Each object in the `data` array has these fields:

| Field | Meaning |
|---|---|
| `type` | Always `connector_request_requester` |
| `actor` | The member who asked, as a `user_actor` |
| `created_at` | When the member asked (RFC 3339) |
| `directory_connector_id` | The directory connector's `mcpd_` ID |
| `status` | `pending`, `approved` or `denied` |
| `resolved_at` | When the request was decided (RFC 3339) |
| `resolution_id` | The decision that answered the request |
| `resolved_by` | Who decided |

A request stays `pending` until someone decides it, and then becomes `approved` or `denied`. While it is pending, `resolved_at` is null. The `resolution_id` starts with `rsln_` and is null in the same cases as a Connector Request's `resolution_id`.